**Worked example: filtering a long Canopy backlog**

Canopy is the JIRA-like app specified by the build plan in Anthropic's archived riv2025-long-horizon-coding-agent-demo repository. Suppose a backlog holds 150 issues and a user filters it with two field comparisons joined by AND, one of them using the relative date `-7d`.

**Parsing.** The plan lays out three stages. The query string is split into tokens, the tokens are parsed into an abstract syntax tree (AST), and the AST is evaluated against issue objects. Besides field comparisons and AND, the parser has to handle OR, NOT, parentheses, the relative date `today` and absolute dates. The agent may use a parsing library or write a simple recursive descent parser.

**Keeping the view responsive.** Several of the plan's performance guidelines bear on this screen. With 150 items the backlog is past the threshold of 100 at which very long backlogs are virtualized with react-window. Search input is debounced by 200ms. React Query supplies caching, background refetching and optimistic updates, and large lists are paginated if needed. Elsewhere in the app, expensive calculations such as sprint velocity are memoized and heavy components such as charts are lazy loaded.

**Testing.** The filter parser is a named unit-test target, together with date utilities and calculations. The remaining layers of the testing strategy are component tests with Testing Library, full-workflow integration tests with Cypress or Playwright, manual testing of each integration scenario, cross-browser testing on Chrome, Firefox, Safari and Edge, and API integration tests of data persistence via Lambda/DynamoDB.